Contentsquare's plugin for Claude has six tools whose names start with compute. They are computeSiteMetrics, computeFunnel, computeImpact, computeJourney, computePageComparison and computePageGroupMetrics. All six appear in the tool list on the plugin's Claude marketplace page, which names 21 tools in total for Contentsquare, an experience analytics platform for digital businesses.